**I assumed the slides in the AI Fluency pK-12 trainer kit were just a few samples that I'd have to expand into a real presentation. Is that right?**

No, the deck is more than a sample. In Claude Academy's "AI Fluency for pK-12: Train the Trainer" course, the deck is the full workshop, laid out slide by slide and ready to project. You can open it and present it to a group of pK-12 educators without building additional slides to fill out the session. It is one of the kit's three ready-to-use pieces, alongside a facilitator guide with notes for every slide and a learner workbook for participants.